Developers at a manufacturing plant report that Claude can't read web pages from the Code tab of Claude Desktop, even for documentation sites that load in their browsers. The network administrator notices that each failure follows an attempt to reach api.anthropic.com, a host that the plant's network blocks.

The plant runs a third-party (3P) deployment, and Claude Desktop v1.37937.0, released on 2026-08-25, added a setting for this case: `skipWebFetchPreflight`. When it is enabled, Code sessions no longer contact api.anthropic.com before fetching a web page. That fixes page fetches failing on networks that block the host. The setting is off by default, so updating the app alone changes nothing. The administrator needs the fleet on v1.37937.0 or later and has to enable `skipWebFetchPreflight` in the deployment's configuration.